Hana maintains three tool servers for her logistics team: one in Python, one in Node.js and one compiled binary. She finished building the chatbot from the Rust version of the Model Context Protocol (MCP) "Build an MCP client" tutorial, typed `cargo run`, and got only a usage line before the program quit.

That is the expected result, because bare `cargo run` without a server command prints the usage message and exits. The client starts the MCP server itself, so it needs to be told how. Hana should type `cargo run --` followed by the command she would normally use to start the server:

```bash
# Python server
cargo run -- python path/to/server.py

# Node.js server
cargo run -- node path/to/build/index.js

# Executable server
cargo run -- path/to/server-binary
```

All the arguments after `--` are treated as the server command.